Sessions behind the self-hosted Agent Proxy for Claude Code, a public beta, can work with github.com using git access that claude.ai configures for them, provided the runner satisfies the Anthropic git proxy's requirements. That access is called Anthropic-managed git. It weakens blocks on GitHub hosts set through Claude Tag bundle rules or a request hook, because a runner that uses it can leave more GitHub access available through Anthropic. Review those limits before turning it on.